**Q: Can I leave out `name` on an MCP server if there's just one, and is a plain `http://` address fine for testing?**

No to both. In the MCP connector (beta) for the Claude Messages API, each entry in `mcp_servers` describes a Model Context Protocol server and needs three string fields:

- `type`: `url` is currently the only supported value.
- `url`: the server's address, which must start with `https://`.
- `name`: a unique identifier for the server. Exactly one MCP toolset (an `mcp_toolset` entry in the `tools` array) must reference it.

```json
{
  "type": "url",
  "url": "https://example-server.modelcontextprotocol.io/sse",
  "name": "example-mcp"
}
```

A fourth field, `authorization_token`, is optional and is used when the server requires an OAuth token.